**Holding a wait call**

Holding a wait call means leaving Claude's call to the `wait` tool unanswered for a while. It is part of async tools in the Claude API, on models that support them. Don't hold it if no call is running, since no result can arrive. Don't hold it if the response also calls another tool, including a server tool call or MCP connector call with no result: one message answers every call, so that tool's first result would be delayed. Otherwise, hold until a running call has a result to send, the user sends a message, or the time limit passes, whichever comes first.